**Can `worker.inputrc` live in the workspace with everything else?**

*I like one folder per project. For my local self-hosted Claude Managed Agents worker, I'd put the inputrc file inside the `--workdir` directory. Also, what is the file even for?*

Keep it out of the working directory, because the agent's file tools could rewrite it there. A location such as `$HOME/.config/cma` works.

The file turns off completion in the shell behind the worker's `bash` tool. With completion on, that shell would consume each tab character in an agent's command. Two lines handle it:

```bash
mkdir -p "$HOME/.config/cma"
cat > "$HOME/.config/cma/worker.inputrc" <<'EOF'
$include /etc/inputrc
set disable-completion on
EOF
```

Point the shell at the file by setting `INPUTRC="$HOME/.config/cma/worker.inputrc"` when you start `ant beta:worker poll`.